The Freshservice plugin for Claude offers five service catalog tools, according to the tool list on its Claude marketplace page:

- `placeRequestServiceCatalogItem`
- `fetchServiceCatalogItem`
- `fetchServiceCatalogItems`
- `fetchServiceCatalogItemSearch`
- `fetchServiceCatalogCategories`

Four of the five names begin with fetch and refer to an item, items, item search and categories. The remaining name begins with placeRequest.